**Can a workspace with our own key keep nothing stored?**

*I assumed encryption keys and retention settings were unrelated. Could we attach our key to a Claude Platform workspace and also have that workspace retain no data?*

The two are linked. On Claude Platform, any workspace that has a customer-managed encryption key (CMEK) attached is required to retain data. CMEK is the feature where you create a key in your own AWS KMS, Google Cloud KMS, or Azure Key Vault and Anthropic uses it to encrypt certain data at rest. Consider the retention requirement before you attach a key to a workspace, because an attached key can't be removed or replaced.